Claude Platform on AWS makes the browser use tool available through the Messages API. With this tool, Claude navigates and interacts with webpages while your application runs the browser. Eleven models are supported on the platform: Claude Fable 5.2, Claude Fable 5.1, Claude Fable 5, Claude Opus 5.6, Claude Opus 5.5, Claude Opus 5, Claude Opus 4.8, Claude Sonnet 5.6, Claude Sonnet 5.5, Claude Sonnet 5, and Claude Haiku 5.5.